To work out whether a Claude Platform on AWS organization is on Start, Build, or Scale, don't rely on the label on the **Rate limits** page in the Claude Console. That label stays identical for all organizations on this platform, whichever usage tier applies, so it won't change after a move to a higher tier either. The badge always reads **Custom tier**.